**Base URL and key option names for `bedrock-mantle`, by language**

A coding bootcamp instructor is porting one chatbot exercise to every language her students use, and the Python spellings `base_url` and `api_key` don't carry over everywhere. Each version points the standard Anthropic SDK client at Claude in Amazon Bedrock by setting the base URL to `https://bedrock-mantle.{region}.api.aws/anthropic` and passing a Bedrock bearer token as the API key.

| Language | Client | Base URL | Key |
| --- | --- | --- | --- |
| TypeScript | `Anthropic` | `baseURL` | `apiKey` |
| Go | `anthropic.NewClient()` | `option.WithBaseURL()` | `option.WithAPIKey()` |
| Java | `AnthropicOkHttpClient.builder()` | `.baseUrl()` | `.apiKey()` |
| C# | `AnthropicClient` | `BaseUrl` | `ApiKey` |
| PHP | `Anthropic\Client` | `baseUrl` | `apiKey` |
| Ruby | `Anthropic::Client` | `base_url` | `api_key` |
| Rust | `Client::builder()` | `.base_url()` | `.api_key()` |

A bearer token is the only authentication this setup accepts. AWS SigV4 signing needs the dedicated Bedrock Mantle client, such as `AnthropicBedrockMantle` in TypeScript.